**Decision guide: where privacy-legal triage sends you next**

The use-case-triage skill (`/privacy-legal:use-case-triage`) belongs to the privacy-legal plugin in Anthropic's claude-for-legal repository. It determines whether a privacy impact assessment (PIA) or data protection impact assessment (DPIA) is needed and routes to the next step. These questions follow its instructions to Claude.

**Did you submit a feature list, roadmap or backlog?** Expect a summary table at the top, giving each activity a classification (🟢 Proceed, 🟡 PIA required, 🟠 DPIA mandatory, 🔴 Stop) and its key condition or blocker. Each non-PROCEED entry is expanded afterward.

**Was the result PIA REQUIRED or DPIA MANDATORY?** Claude is told always to end with this offer:

> "Want me to start the PIA now? I can run the intake questions and produce the assessment document without you needing to run a separate command."

- Accept, and Claude loads the `pia-generation` skill in the same conversation, passing along the activity description and any triggers already identified.
- Decline, and the triage result stands. The PIA can be started at any time with `/privacy-legal:pia-generation [activity]`.

**Does an AI system make or influence decisions about individuals?** An AI impact assessment is then likely required on top of the PIA. The handoff names `/ai-governance-legal:aia-generation [activity]` and advises running it in parallel, adding that "they're not substitutes."

**Is the activity a new product feature or launch?** The handoff suggests bringing in product counsel with `/product-legal:launch-review`, which, according to the skill, will detect the privacy component and route to the privacy plugin.

The last two questions are answered separately. Only a handoff that is actually relevant gets flagged, and the pair is not attached to a result as boilerplate.